The Claude Teams and Claude Enterprise product interfaces are not eligible for zero data retention (ZDR), and Anthropic's Legacy ZDR arrangement does not cover them. Claude for Excel is also not currently ZDR-eligible. A single exception applies to the Teams and Enterprise rule: Claude Code on Claude Enterprise has a ZDR offering of its own, separate from Legacy ZDR and limited to qualified accounts.